**Q: What groundwork must be done before an ip-legal OSS review memo is delivered?**

The oss-review skill in Anthropic's claude-for-legal repository has a pre-delivery quality checklist, and its first two items cover groundwork. First, the practice profile and any OSS policy must have been loaded. The practice profile is the file written by the plugin's cold-start interview, at `~/.claude/plugins/config/claude-for-legal/ip-legal/CLAUDE.md`, and an uploaded OSS policy sets the team's accepted, review and banned licenses. Second, the deployment model must have been established before obligations were classified. The deployment model is how the software is used: SaaS, distributed binary, internal only, or embedded. The order matters because the same dependency list triggers different obligations depending on that model.